Earlier in the day, a developer on a camping-gear rental assistant tried the sample `hello-mcp` server, so a namespace is already in place. He now holds a token from the Claude Console and a signed certificate, and is unsure whether to skip namespace creation.

He can run it anyway. For MCP tunnels on Claude Platform (research preview) installed with Helm without programmatic access, the namespace command is a no-op when `mcp-tunnel` already exists. The two Secrets follow:

```bash
kubectl create namespace mcp-tunnel --dry-run=client -o yaml | kubectl apply -f -
kubectl -n mcp-tunnel create secret generic mcp-tunnel-token \
  --from-literal=tunnel-token='eyJ...'
kubectl -n mcp-tunnel create secret generic mcp-tunnel-cert \
  --from-file=tls.crt=data/tls.crt \
  --from-file=tls.key=data/tls.key
```

He swaps `eyJ...` for the real tunnel token. The Secret names are configurable, while the keys `tunnel-token`, `tls.crt` and `tls.key` have to stay exactly as written.